A backend engineer, Tomás, works in the Code tab of Claude Desktop on third-party (3P). He sets the `CLAUDE_CODE_EFFORT_LEVEL` environment variable to a high value and also tries the `/effort` command, yet his session never thinks harder than a medium level. He suspects a bug.

The cause is more likely his company's configuration. Administrators can put `maxEffort` on a model's entry in `inferenceModels`, the list of models that the picker offers, to set the highest effort level for that model. In Code sessions, the cap also limits Claude Code's own effort settings, such as the `CLAUDE_CODE_EFFORT_LEVEL` variable or the `/effort` command. Neither route gets past it.

To go higher on that model, Tomás needs the administrator to raise `maxEffort` on its entry, for example from `medium` to `high`, `xhigh`, or `max`.